A hillclimb eval on Claude Platform can keep an executive summary that changes as the work proceeds. The model writes it in markdown, rewrites it once each round ends, and gives it a final form with four parts. In `state.json` this text sits in `narrative`, inside the optional `summary` object. The best variant is recorded in the same object by its id, in a string field named `best_variant`.